A consultant is designing an agent that shortlists customer stories for a lead agent. He wants the shortlist to arrive with the same fields every time instead of as loose paragraphs.

In the Claude Cookbook multiagent recipe for Claude Managed Agents (beta), published May 3, 2026, specialist subagents report to the coordinator, the agent that sequences them, via `send_to_parent`. Each specialist's system prompt fixes the JSON shape to return. The case-study picker's prompt, written as a Python string, ends with that instruction:

```python
system = """The case study library is in /mnt/user-data/case_studies/. Each file is one customer story.
You will be given a prospect's industry, size, and top priorities. Read the library, score each study on relevance, and pick the two best matches.
Return via send_to_parent: {"picks": [{"file": ..., "customer": ..., "why_relevant": ...}, ...]}"""
```

He can close each helper's prompt with a similar line listing his own fields.